Three entries appear in the listing below: the directory at 4.0K, a guidelines file at 1.5K and a refund policies file at 2.0K. The directory's own line precedes the lines for its files.

```text
"Here're the files and directories up to 2 levels deep in /memories, excluding hidden items and node_modules:\n4.0K\t/memories\n1.5K\t/memories/customer_service_guidelines.xml\n2.0K\t/memories/refund_policies.xml"
```

An application returns this example string in a `tool_result` block after a Claude 4 or later model runs `view` on `/memories` with the Claude API memory tool.